A team already tracing `claude-opus-5-5` on the Claude API may ask which AWS option keeps the same set of traceable APIs. The option has to list OpenTelemetry for Messages API requests and for Managed Agents sessions, with every model included. The two Bedrock platforms, Amazon Bedrock and Amazon Bedrock (bedrock-runtime), list only the first of those. The match for the Claude API, on both APIs and all models, is Claude Platform on AWS.